Access to Claude's memory-curation jobs does not follow from the header used for Managed Agents sessions. A request carrying nothing but `managed-agents-2026-04-01` is not granted entry to dreams, the research preview jobs on the Claude API that merge duplicate memories and surface insights from earlier sessions. The dream endpoints have a beta header of their own, and the value they require is `dreaming-2026-04-21`.